**Q: What does the YieldBook group in the LSEG Financial Analytics Plugin actually contain? I need OAS and cashflow schedules.**

The Fixed Income Analytics (YieldBook) category, placeholder `~~yieldbook`, has four tools on LSEG's LFA MCP Server:

- `yieldbook_bond_reference` supplies reference data: security type, sector, ratings, coupon, maturity and issuer.
- `yieldbook_cashflow` projects future coupon and principal payment schedules.
- `yieldbook_scenario` shows price and yield under parallel rate shifts.
- `fixed_income_risk_analytics` returns OAS, effective duration, key rate durations and convexity.

For your two needs, OAS comes from `fixed_income_risk_analytics`, the one tool in the group whose name lacks the `yieldbook_` prefix, and the schedules come from `yieldbook_cashflow`.